Should the provider for Claude API tracing be registered with OpenTelemetry, or handed to the client? The Anthropic Python SDK supports both. If you register it, the client needs no tracing arguments: run `trace.set_tracer_provider(provider)`, with `trace` imported from `opentelemetry`, and then `client = Anthropic()`. If a client should use one particular provider, state it at construction with `Anthropic(open_telemetry={"tracer_provider": provider})`. The registered route relies on `trace.set_tracer_provider`; the explicit route relies on the `tracer_provider` key inside `open_telemetry`.